**Q: The base URL and token lines in `/status` look fine to me. Is that proof that Claude Code can actually talk to our LLM gateway, or is there a real test?**

One step remains, because the lines can look correct while a message to Claude still fails. Close the `/status` menu and type any prompt into Claude Code; the content doesn't matter. If Claude replies normally and no error appears, the connection through the gateway, your organization's proxy to the model provider, is working.

Should the prompt fail even though `Anthropic base URL` and the `Auth token` or `API key` line seem right, move on to troubleshooting the gateway error.